Which model should go first on the test list? A head of research at a wealth manager has time to trial only a couple, and she needs one that handles both everyday finance questions and harder chains of reasoning.

One outside opinion appears on Anthropic's Claude for financial services page, where a customer says: "Claude Fable 5 is the strongest finance-first model we've tested, both on general finance and reasoning. It's a notable step up." The verdict covers the two areas she cares about, general finance and reasoning. Its scope is the set of models that this customer had tested, and it is the customer's judgment, published by Anthropic. She can use it as a reason to include Claude Fable 5 in her own trial.